Combined with `tool_choice` `auto`, the `disable_parallel_tool_use` flag means at most one tool call per response, and that remains true on Claude models that reject forced tool use: Claude Fable 5.1 and 5.2, Claude Mythos 5.1 and 5.2, Claude Opus 5.5 and 5.6, and Claude Sonnet 5.5 and 5.6. What the Claude API does not offer on them is the "exactly one call" combination, which pairs the flag with `any` or `tool`, because those two types return a 400.

```json
"tool_choice": {"type": "auto", "disable_parallel_tool_use": true}
```